Lowercase property names copied from a colleague's notes get a veterinary-scheduling vendor's C# developer nowhere. He needs a tool window listing every member of the company's Anthropic organization, including those beyond the first batch returned.

Claude Platform's Admin API serves organization data, and the C# SDK has included it since the releases of August 26, 2026. Its accessors are PascalCase throughout, and so are parameter names such as `Limit`. The member list call is:

```csharp
client.Beta.Organization.Users.List(new() { Limit = 10 })
```

With the resulting page stored in a variable named `page`, its `Paginate()` method continues through the remaining pages automatically:

```csharp
await foreach (var u in page.Paginate())
{
    // ...
}
```

An Admin API key (`sk-ant-admin...`) in `ANTHROPIC_API_KEY` is picked up by the default client.